Analyzing how hundreds of documents relate to one another, with full context kept throughout, is a task Anthropic associated with long context in its August 12, 2025 announcement. The document sets it had in mind included legal contracts, research papers and technical specifications. Anthropic's label for this kind of work was document synthesis, one of its listed uses for Claude Sonnet 4 with 1 million tokens of context.